**How to build the judge before an AI code migration**

Anthropic's July 16, 2026 guide to migrating codebases with Claude Code sets one prerequisite ahead of its six steps: a strong judge, meaning a check that evaluates both the original code and the ported code on equal terms. A project without one has no exit condition and no measure of success. An existing test suite may not qualify as it stands, because tests written in the original language often depend on internal functions that won't exist in the target code.

1. **Categorize the existing tests.** Use Claude to identify which tests can be expressed as external calls and which rely on internals that won't port.
2. **Rewrite for portability.** Convert the external-facing tests into assertions that can run against both the original and the port. Have adversarial agents verify that the rewritten tests don't weaken the assertions.
3. **Validate the judge.** Run it on the original code and confirm that it passes. Then run it on deliberately broken code and confirm that it fails. In Anthropic's words, "a judge that doesn't catch breakage isn't a judge."

Starting points differ by project. When Jarred Sumner moved Bun from Zig to Rust, he had a large test suite written in a third language, TypeScript, an advantage that Anthropic notes most projects won't have. Mike Krieger, porting a Python codebase to TypeScript, created a parity harness of seven real-world scenarios and counted any change in behavior as a bug to be fixed.

Teams that want a template for the wider process can use Anthropic's Migration starter kit. It is a generalized version, and it is not what Sumner's or Krieger's port ran on.